`betaZodTool` defines a tool for the Claude Managed Agents session tool runner (`client.beta.sessions.events.toolRunner`) in TypeScript. Import it from `@anthropic-ai/sdk/helpers/beta/zod`, and import `z` from `zod/v4`. It takes `name`, `description`, a Zod `inputSchema` and an async `run` function. The `name` must match the custom tool's name on the agent.

```typescript
import { betaZodTool } from "@anthropic-ai/sdk/helpers/beta/zod";
import { z } from "zod/v4";

const runTests = betaZodTool({
  name: "run_tests", // named as on the agent
  description: "Run the test suite",
  inputSchema: z.object({ test_path: z.string() }),
  run: async () => "All 42 tests passed.",
});
```